**Do we have to host our own identity provider before GitHub Actions can federate with Claude? And what URL goes in the issuer field?**

You don't host anything. GitHub runs an OpenID Connect (OIDC) issuer for Actions at `https://token.actions.githubusercontent.com`, and every workflow run can ask it for a signed identity token (the job needs the `id-token: write` permission). Anthropic's Workload Identity Federation (WIF) exchanges that token for a short-lived Claude API access token.

The URL shows up in two places. The decoded token carries it as the `iss` claim:

```json
{ "iss": "https://token.actions.githubusercontent.com" }
```

The federation issuer that you register with Anthropic carries it as `issuer_url`:

```json
{
  "name": "github-actions",
  "issuer_url": "https://token.actions.githubusercontent.com",
  "jwks": { "type": "discovery" }
}
```